**Q: I'm new to Anthropic's sales plugin from the knowledge-work-plugins repo. If I have it summarize a call, it won't email the customer or change my CRM before I've seen anything, correct?**

Correct. According to the plugin's README, nothing is written to the CRM or sent until you say so. After a call, run:

```
/sales:call-summary
```

Then paste your notes or transcript. If your call recorder is connected, you can name the call instead. You get four things back: a summary, a follow-up email draft, a team summary and proposed CRM updates. The email stays a draft and the CRM updates stay proposals until you give the go-ahead.